The team behind a recipe-planning agent has replaced every history edit it could find ahead of a move from Claude Opus 5.5 to Claude Opus 5.6. Reading the code by hand left doubts, since some helper function may still be rewriting an old message.

The prefix check test is meant for finding such missed edits. The prefix check is the API's verification that the `system` prompt, `tools` and messages before a returned thinking block are unchanged, and on Claude Opus 5.6 a failure returns a 400 error by default.

The team can begin testing on Claude Opus 5.5, but that run has two gaps. It doesn't cover progress updates, the `thinking` blocks holding text between tool calls, and it doesn't cover MCP tool lists. An agent that chains tool calls or uses the MCP connector could hide problems there, so the test should be run on Claude Opus 5.6 itself.